# Code review: a tool counter for Claude Code

The submission is the JavaScript hooks module of a Claude Code mod (v2.1.287 or later), a plugin that responds to events through handlers called hooks. It should count Claude's tool calls, display the count through a separate `ui.render` hook, and report it with `/tally`. Two hooks from inside `register(on)` are under review:

```javascript
on('tool.call', async ($, e, next) => {
  calls += 1
})

on('command.run', { command: 'tally' }, async () => {
  return { text: 'first-mod: Claude has made ' + calls + ' tool calls since this mod loaded' }
})
```

**1. The `tool.call` hook drops `next`.** This event comes just before Claude uses a tool. The `next` function is what hands an event to the other mods and then to Claude Code's own behavior, returning the result. A counter only needs to observe, so it should return `next(e)` and let the tool run as usual.

**2. Nothing requests a redraw.** Add `$.ui.invalidate('ui.render')` after the increment. It asks Claude Code to draw the interface again so the updated count shows.

**3. Leaving `next` out of `command.run` is correct.** This hook answers the event: it returns the text for the transcript itself. Answering and observing are two of the three patterns in the `first-mod` tutorial; the third, rewriting, calls `next` with an altered copy of `e`.

**4. Remove the hard-coded prefix.** Claude Code already places the plugin's name in front of a command's text.

Revised version:

```javascript
on('tool.call', async ($, e, next) => {
  calls += 1
  $.ui.invalidate('ui.render')
  return next(e)
})

on('command.run', { command: 'tally' }, async () => {
  return { text: 'Claude has made ' + calls + ' tool calls since this mod loaded' }
})
```